**Stopping input from accumulating to 100k+ tokens**

An agent working through a ticket queue can see its input tokens build up to 100k+ as more tickets are handled. Periodically replacing the history with a summary prevents that: input resets each time and stays bounded. The Claude Cookbook tutorial dated November 24, 2025 named this as one effect of SDK-based automatic context compaction, which triggers when token usage crosses a configurable threshold. In the Anthropic Python SDK, the parameter to set is `compaction_control`. Those on Opus 4.6 were advised to use server-side compaction, which requires no SDK-level configuration.